**Lab exercise: watch Claude's summarized thinking arrive in a terminal**

*Objective.* Use the Anthropic Python SDK to call the Claude API so that a user sees a summary of how Claude reached its answer, followed by the answer itself.

*Step 1.* Type in the program below. The request opts in to summaries by setting `display` to `"summarized"` inside the `thinking` parameter.

```python
import anthropic

client = anthropic.Anthropic()

prompt = "Which is cheaper per item: a 3-pack for $7.50 or a 5-pack for $12.00?"

with client.messages.stream(
    model="claude-opus-5-6",
    max_tokens=16000,
    thinking={"type": "adaptive", "display": "summarized"},
    messages=[{"role": "user", "content": prompt}],
) as stream:
    for event in stream:
        match event.type:
            case "content_block_start":
                print(f"\n[{event.content_block.type}]")
            case "content_block_delta":
                delta = event.delta
                match delta.type:
                    case "thinking_delta":
                        print(delta.thinking, end="", flush=True)
                    case "text_delta":
                        print(delta.text, end="", flush=True)
```

*Step 2.* Run it and record the labels. Each `content_block_start` event prints the type of the block that is opening, so a response that includes thinking shows `[thinking]`, the summary, `[text]`, and then the answer. The wording below is only an illustration:

```text
[thinking]
Divide each price by the count: $2.50 versus $2.40.
[text]
The 5-pack is cheaper, at $2.40 per item.
```

*Step 3.* Note what you see if the `[thinking]` label never appears. Claude Opus 5.6, like the other supported models, can skip thinking, and the first label is then `[text]`.

*Write-up.* Name the three request arguments besides `messages` (`model="claude-opus-5-6"`, `max_tokens=16000` and the `thinking` value), and say which line of the loop prints the summary and which prints the answer.